**I work alone, just me and my laptop. I assumed the Claude Code ROI Measurement Guide was only for people running big engineering departments. Am I wrong about that?**

You are, because the guide is written for both ends of the range. The Claude Code ROI Measurement Guide, which lives in the anthropics/claude-code-monitoring-guide repository on GitHub, addresses individual developers as well as people managing a large engineering team. For either reader, its stated aim is the same: to provide the tools and metrics needed to make data-driven decisions about AI coding assistance. ROI here means return on investment, and a solo developer is one of the two audiences that the README names.